A **move** in Claude for Government happens when a routing rule sends an existing person to a different organization. It ends the person's active sessions and takes away the seat and role they held in the organization they leave. In the new organization they join as a User, or in the role that its group mappings give them, and they are reseated according to the seats it has available. The account itself is kept. Admin API keys that the person created are not revoked by the move.